Offering to publish a dashboard "later" or "once X is confirmed" promises a run that nobody has scheduled. For that reason, when publishing was impossible or failed and the page went into the conversation instead, a skill makes no such offer, and it avoids the words "updated," "published," "scheduled" and "shared." The wording rule for these fallback runs is in `live-dashboard.md`, part of Anthropic's Claude for Manufacturing plugin.